**Batch moderation with Claude: what output format should I ask for?**

Ask for only a JSON object with a single `violations` list, covering all the messages that contain violations. Put this in the prompt that you send to the Claude API along with the batch of messages:

```
Respond with ONLY a JSON object, using the format below:
{
  "violations": [
    {
      "id": <message id>,
      "categories": [list of violated categories],
      "explanation": <Explanation of why there's a violation>
    }
  ]
}
```

Each entry has three fields. The `id` identifies the message, `categories` lists the unsafe categories it violated, and `explanation` says why it counts as a violation. If you build the prompt as a Python f-string, double the braces (`{{` and `}}`) so that they appear literally in the text.